Plan quietly, then ask for everything independent at once: that is the behavior wanted from Claude Fable 5.1 when a coding or computer-use agent on the Claude API has been calling tools turn by turn. One sentence asks for it: "First privately list what you need next; then request every item that doesn't depend on another's result in this one response." Items that wait on another call's result fall outside what it asks to group. This sentence is the tool-call batching nudge.